**integration-management (corporate-legal plugin)**

`integration-management` is a skill in the corporate-legal plugin, also titled the Corporate Counsel plugin, in Anthropic's GitHub repository anthropics/claude-for-legal. It works as a tracker for post-closing M&A integration, the period after an acquisition has closed. The skill provides four things: a phased workplan, consent tracking, contract assignment at scale and weekly status reports. Its description lists the user phrases it is meant for, among them "post-closing", "consents outstanding", "contract assignment", "integration status" and "what's left on the deal".